`system=` on `client.messages.create()` is the destination for instructions that a Text Completions prompt placed ahead of its first `HUMAN_PROMPT` marker. The rest of the prompt maps onto `messages`: each `HUMAN_PROMPT` section becomes a `user` entry and each `AI_PROMPT` turn becomes an `assistant` entry, alternating as they did in the string. The `anthropic` Python SDK 1.x requires this port because it removes Text Completions and both constants.

```python
# 0.x prompt: f"Answer briefly.{HUMAN_PROMPT} Name a planet.{AI_PROMPT}"
message = client.messages.create(
    model="claude-opus-5-6",
    max_tokens=256,
    system="Answer briefly.",
    messages=[{"role": "user", "content": "Name a planet."}],
)
```